Experimental features and new model capabilities can be used before they join the standard Claude API, provided the request opts in. Compaction with preserved thinking, where select Claude models keep thinking valid in turns that follow an API-written summary, works this way: the request carries the value `compact-2026-09-04`. The mechanism for this kind of early access is called a beta header.